**Q: I expected every use of our encryption key to show up in Anthropic's Compliance API Activity Feed, but I only see an entry from when we changed the setup. Is something missing?**

Nothing is missing. For customer-managed encryption keys (CMEK), the Compliance API Activity Feed shows changes to your CMEK configuration. Key operations, such as wrapping or unwrapping the data keys that encrypt your stored data, don't appear in it.

To follow key usage, look at your cloud's audit log, which can record every operation Anthropic performs with the key. Some setups require you to enable that logging first. In practice you consult two places: the Activity Feed for configuration changes and the cloud log for key operations.